**Q: A colleague told me that more than half of Anthropic's course on evaluating prompts is spent on promptfoo. Is that true?**

Your colleague is right. Five of the nine lessons in Anthropic's prompt evaluations course, in the anthropics/courses GitHub repository, are about promptfoo, and they fill positions 5 to 9:

- Lesson 5: "Promptfoo for evals: an introduction"
- Lesson 6: "Writing classification evals with promptfoo"
- Lesson 7: "Custom graders with promptfoo"
- Lesson 8: "Model-graded evals with promptfoo"
- Lesson 9: "Custom model-graded evals with promptfoo"

So the promptfoo part opens with an introduction, continues through classification evals and custom graders, and closes the course with two lessons on model-graded evals, the second of them custom. "Evals" here means evaluations that measure prompt quality.